Fatima's company routes Claude Code through a gateway, which she sets up in her shell with `ANTHROPIC_BASE_URL` and `ANTHROPIC_AUTH_TOKEN`. New tasks start fine, but when she comes back to one that stopped overnight, it reports `Not logged in`.

Claude Code v2.1.211 fixed this for background sessions, the conversations managed in agent view (a research preview, opened with `claude agents`). Waking a stopped session by attaching to it or replying to it once again forwarded the shell's gateway `ANTHROPIC_BASE_URL`, under the same conditions as a fresh dispatch. A session authenticated through a gateway `ANTHROPIC_AUTH_TOKEN` then resumed on the gateway. The fix applied when the attach or reply comes from the directory the session runs in, so Fatima does it from that directory.